**We run Slack Enterprise Grid. Does disconnecting the grid from Claude Tag clear data for every workspace in it?**

Only for workspaces without a pairing of their own. When an Owner disconnects an Enterprise Grid, Claude stops responding in those workspaces and Claude Tag deletes the same data as a workspace disconnect: sessions and transcripts, memory, channel routines and their artifacts, scopes, and account links. The app's installation credentials for those workspaces are deleted too.

Workspaces you paired individually stay connected and keep their data until you disconnect each one. Until all of them are disconnected, some data from the rest of the grid can also stay, such as members' account links and the sessions, memory, and routines in channels shared across the grid's workspaces.